**Q: I assume `agentpolicy stop` in openshell-policy starts by interrupting the Managed Agents session and then cleans up the sandbox?**

The order is the reverse, because an interrupt alone is not a stop. After recording the stop in its ledger, the openshell-policy reference (anthropics/claude-quickstarts) takes three steps for each running NVIDIA OpenShell sandbox that the stop covers. First it replaces the sandbox's network rules with none through `UpdateConfig`, which hot-reloads, so no new connection leaves the sandbox whatever the agent loop does. In testing, the OpenShell supervisor picked up the empty policy about eight seconds later. Second, it calls `StopSandbox`, which ends the worker and its tools. Only then does it send the Claude Managed Agents session `user.interrupt`, using the operator's API credential.